`b.Content.Content` lists the files that Claude wrote during code execution, one entry per file, in the Anthropic Go SDK. Each entry has a `FileID`. The same path exists on both result blocks, `BashCodeExecutionToolResultBlock` and `CodeExecutionToolResultBlock`, so one slice can gather ids from either kind of block in a Claude API response.

```go
var fileIDs []string
for _, block := range response.Content {
    switch b := block.AsAny().(type) {
    case anthropic.BashCodeExecutionToolResultBlock:
        if b.Content.Type == "bash_code_execution_result" {
            for _, output := range b.Content.Content {
                fileIDs = append(fileIDs, output.FileID)
            }
        }
    case anthropic.CodeExecutionToolResultBlock:
        for _, output := range b.Content.Content {
            fileIDs = append(fileIDs, output.FileID)
        }
    }
}
```